`zoom-webhooks` and `zoom-websockets` are two event skills of the partner-built Zoom plugin for Claude. The plugin's Query Routing Playbook assigns `zoom-webhooks` to queries about receiving event callbacks via HTTP, and describes its purpose as event lifecycle notifications. It assigns `zoom-websockets` to queries that need a lower-latency event stream, and describes that skill as persistent real-time event transport. The playbook is a reference file of `zoom-general` in Anthropic's knowledge-work-plugins GitHub repository.